# Worked example: moving a Safety Cases tool to Claude Platform on AWS

A team has a small tool that lists Safety Cases, the items Anthropic sends an organization to investigate and answer within 7 calendar days. The tool was written against `https://api.anthropic.com` with Claude API credentials, and now it must run on Claude Platform on AWS, where the Safety Cases API is also in beta as part of the Compliance API.

The team first confirms that the Compliance API is turned on. Next comes IAM. The principal that makes the calls needs the IAM actions for Safety Cases, along with the two AWS STS actions that every caller needs. Since the Safety Case actions span every workspace, the team grants them only to the principal the tool runs as.

One engineer proposes looping over regions and merging the results. That work is unnecessary: any region's base URL will do, because each returns the Safety Cases of all regions. The team picks one and puts it where `https://api.anthropic.com` was.

For authentication, the Claude API credentials are swapped for AWS credentials. The `anthropic-workspace-id` header isn't needed for these requests, so nobody adds it. The `anthropic-version` header stays, as it goes on every request.

Finally the team lists cases at `/v1/compliance/review/cases`. The response is 200 with no cases in it, which is a pass: the principal can list Safety Cases. The tool can then be extended to read flagged messages and send the team's responses.